Can Java code jump straight to opening a Claude Managed Agents (beta) session without an agent? It cannot, since session creation takes a reference to an agent that was made beforehand, such as `.agent(agent.id())`. The agent may be defined in a version-controlled file and synced with `ant apply`, the recommended approach. When it is provisioned programmatically with the Anthropic Java SDK, the call that must come before any session is `client.beta().agents().create()`.